The `packages` field of a Claude Managed Agents (beta) cloud environment installs its Go modules before the agent can set `GOPRIVATE` or `GONOSUMDB`. Under `limited` networking, those two Go settings are what let modules from hosts other than the well-known public ones get around the failing `sum.golang.org` checksum lookup. Such modules should therefore be installed during the session and left out of `packages`.